**Elapsed-time prompting for Claude Opus 5.5 on offline physics work**

Elapsed-time prompting pairs a clock such as `[elapsed 252s]`, added before every request, with one sentence in the task: "Time matters here: do not spend time that can be avoided, and the earlier a correct result is obtained, the better." Anthropic tested it on September 24, 2026, with Claude Opus 5.5 on 70 research-level physics problems, four attempts each, using Python, a shell and a file editor offline, without search. The single agent lost 3.0 points for 7% less time and 4% lower cost on the typical problem. One problem produced its entire 14% average time saving. Team time moved 3% or less, with no clear score change.